An organization can attach custom HTTP headers to every Inference hooks request, and the Claude Compliance API activity feed shows which headers those are but never what they contain, because the values are write-only and go unrecorded. An update that touched headers lists the resulting header names, and one that left them unchanged reports null instead. The field to read is `extra_header_names`, found on `inference_hooks_config_updated` activities from `GET /v1/compliance/activities`.